**Remove Slack Channel and the 404 that follows**

The Claude API's beta Remove Slack Channel endpoint, `DELETE /v1/organizations/claude_tag/slack_channels/{id}`, makes the channel's `slch_` identifier unusable as soon as the request returns. From that moment the identifier returns 404, even though sessions, memory and other Claude Tag data are deleted in the background. Sending the same removal a second time therefore gets 404 instead of another confirmation.